# The Claude mobile app as a Claude Code client

A client is a program that connects to work running somewhere else, and the Claude app for iOS and Android plays that role for Claude Code. The phone is where you start a task, monitor it and steer it. The session itself is either in the cloud, as a cloud session or a project, or on your own machine, reached through Remote Control. iPad owners install the iOS app.

Starting a cloud session from the phone takes little input. With GitHub connected, you go to the Code tab, choose a repository and one of its branches, write a description of the task and submit it.

A project is organized differently. It is a conversation in which Claude coordinates several threads of work in parallel and reports back on them. Someone with a single task has little use for that structure, whereas someone with a stream of related work can open the project and see which threads are done and which need attention.

Push notifications tell you when to pick the phone up again. During an active Remote Control session, Claude can notify your phone at two moments: when a long-running task completes, and when Claude needs a decision from you. A line in the prompt such as `notify me when the tests finish` asks for a notification explicitly, and Claude Code's `/config` has two toggles for mobile push notifications. Push notifications can also be turned on for your projects.